**Why is ZDR for Claude structured outputs "qualified"?**

*I saw that word next to the feature and assumed it meant that prompts are kept for a while. Do `strict: true` tools follow a separate rule?*

Prompts aren't what is kept. Structured outputs have qualified eligibility for zero data retention (ZDR). Your prompts are not stored, and neither are Claude's outputs. The one thing that gets cached is the JSON schema, for up to 24 hours counted from its last use. Restrictions apply to Covered Models.

Strict tool use, which you turn on by setting `strict: true` on a tool, has no separate rule. It goes through the same grammar pipeline as JSON outputs, so the same terms cover it.